**Requesting higher output tokens per second**

High output-tokens-per-second inference on the Claude API is known as fast mode. For a request in a beta Message Batch, it is turned on by giving the optional `speed` parameter in `params` the value `"fast"`; the other accepted value is `"standard"`. Depending on the model, the `fast-mode-2026-02-01` beta header must also be sent for the fast setting.